Noisy opens and small samples can prompt an overreaction when someone reads the outcome of an email test. For Mailchimp users, the Claude marketplace plugin Mailchimp Skills – Automations.app lists a skill that interprets results while avoiding that overreaction, and that also designs the A/B or multivariate email experiment in the first place. That skill is named `mailchimp-ab-testing`.